**Unknown property or `AnthropicError` when configuring tool runner compaction in TypeScript**

If TypeScript complains about an unknown property in a `client.beta.messages.toolRunner()` call after an upgrade to the Claude SDK for API version `2026-10-21`, look for leftover client-side compaction settings such as this line:

```typescript
compactionControl: { enabled: true, contextTokenThreshold: 100_000 }
```

The same line caused a thrown `AnthropicError` in v0.129.0 of `@anthropic-ai/sdk`, the version where it quit working. With the `2026-10-21` SDK, both the `compactionControl` option and the module at `@anthropic-ai/sdk/lib/tools/CompactionControl` are gone, so remove the option and any import of that path.